# Test plan: stubbed failures for a PAR and token endpoint client

Stub these responses to exercise a client for the Claude Platform OAuth pushed authorization request (PAR) and token endpoints. The service is in beta, so revisit the stubs when its behavior changes.

## Group 1: JSON with `error` and `error_description`

This is the normal error shape.

| Scenario | `error` | Expected handling |
| --- | --- | --- |
| No `state`, or no PKCE challenge | `invalid_request` | Reported as a missing or invalid parameter |
| `user_profile_id` isn't an active user profile in your organization | `invalid_request` | Same |
| Unknown client ID | `invalid_client` | Reported as an authentication failure |
| Client assertion (the JWT from your identity provider) fails a claims check | `invalid_client` | Message points to **Client authentication history** in the Claude Console, which names the failed check |

That history doesn't record the revocation endpoint, so don't reuse the message for its `invalid_client`. There, someone has to check the assertion's claims directly.

## Group 2: no string `error`

Rate limiting, an outage, an unknown `grant_type`, or an overlong parameter can produce another format, which might not be JSON. Stub plain-text bodies too. The first matching rule wins, so test the order:

1. A refresh request that gets `503` goes to the refresh-failure handling, as it does for any status.
2. `501` is never retried, although it is a `5xx`: Anthropic has turned the endpoint off.
3. `429` and other `5xx` statuses are retried with backoff.
4. Any remaining status is treated as a fault in the request.

## Group 3: retry timing

Send a `429` with a `retry-after` header and assert that the wait is at least that long. Disable the HTTP client's automatic retries in this test. They might not run for such a response, so your own code must send each retry.